Orla, the bookkeeping service with a connector in the Claude marketplace, treats three parts of a transaction as fixed: the amount, the date and the account. Its listing says these are never editable, by anyone. The reason Orla gives is that "an amount is what actually moved." What the connector can correct on a transaction is the category, the payee or the note.